`@opentelemetry/context-async-hooks` is the package that provides `AsyncLocalStorageContextManager`, the context manager used for OpenTelemetry tracing with the Anthropic TypeScript SDK. An instance is handed to `context.setGlobalContextManager`, with `context` imported from `@opentelemetry/api`. Its role in the setup is to let the spans that the SDK creates nest under the application's own spans.

```typescript
import { context } from "@opentelemetry/api";
import { AsyncLocalStorageContextManager } from "@opentelemetry/context-async-hooks";

context.setGlobalContextManager(new AsyncLocalStorageContextManager());
```